# Briefing: Black Diamond in the Claude Marketplace

**What it is.** Black Diamond is a plugin listed in the Claude marketplace under the description "Client, portfolio, and performance data for advisors." The plugin connects Claude to Black Diamond, and its listing says that users then get answers from their own data in plain language. The listing also says that those answers arrive without the user switching screens or running manual lookups. An "Add to Claude" link appears on the listing page.

**Who it is for.** Two groups are named as the intended users: advisors and operations teams. The listing ties them to three situations:

1. prepping for client meetings,
2. researching billing questions, and
3. scanning the book for opportunities, where "the book" refers to the clients and accounts under the user's care.

**What tools it lists.** Six tools are listed for the plugin, and every name begins with the prefix `blackdiamond_`:

```
blackdiamond_ask_data_warehouse
blackdiamond_get_navigation_links
blackdiamond_get_user_context
blackdiamond_invoke_tool
blackdiamond_search_help_documentation
blackdiamond_search_tools
```

After the shared prefix, two of the names continue with `get` (`blackdiamond_get_navigation_links` and `blackdiamond_get_user_context`) and two continue with `search` (`blackdiamond_search_help_documentation` and `blackdiamond_search_tools`). One uses `ask` (`blackdiamond_ask_data_warehouse`) and one uses `invoke` (`blackdiamond_invoke_tool`). The marketplace listing presents these tools by name only.